Mei is writing down how clients use her documentation server so that a load test can imitate it: mostly searches, plus some reads of a readme. The MCP Inspector takes that description as a scenario file, passed with `--load-scenario <file>` in a `--load` run.

The file is a JSON object with a `steps` array, or a bare array of steps:

```json
{
  "steps": [
    { "name": "search", "method": "tools/call", "tool": "search", "args": { "query": "mcp" }, "weight": 7 },
    { "method": "resources/read", "uri": "docs://readme", "weight": 2 }
  ]
}
```

Each step needs a `method` and what it calls: `tool`, `uri` or `prompt`. The optional keys are `args` (for tools and prompts), `meta` (the request's `_meta`), `weight` (a positive number, default `1`) and `name`. Mei can't add keys of her own, since any other key is an error.